A real-estate listing generator built in C# shares one Claude client, but some jobs need a copy that signs in with a token where the shared client uses a key. The team's helper blanks out the key and re-copies the server address and custom headers each time.

`WithOptions` in the Anthropic C# SDK v13 (API version `2026-10-21`) makes most of that helper unnecessary. It produces a copy of the client, adjusted by a modifier. A credential passed in the modifier replaces the client's credential, whichever kind the client held. Setting `AuthToken = token` is enough, and the `ApiKey = null` beside it can be deleted.

When the modifier passes no credential, the copy keeps the original's credential, `BaseUrl` and `ExtraHeaders`. This holds even if the modifier returns new `ClientOptions`. Cloud platform clients differ: their releases that depend on v13 ignore an `ApiKey` or `AuthToken` set through `WithOptions`.